**Comparing the tool groups of the Pipedrive connector for Claude**

The Pipedrive connector in the Claude marketplace gives Claude a direct link to the Pipedrive CRM (customer relationship management system). Users describe in natural language what they want, such as finding a deal, updating a record or managing an activity, and work with live data without changing applications. The listing names 24 tools, the individual operations the connector offers to Claude. Sorted by name, they fall into three groups.

| Group | Count | Tools |
|---|---|---|
| Creating and changing records | 7 | `addActivity`, `addDeal`, `addNote`, `addOrganization`, `addPerson`, `convertLeadToDeal`, `updateActivity` |
| Retrieval | 13 | `getActivities`, `getActivity`, `getDeal`, `getDeals`, `getLeadConversionStatus`, `getNote`, `getNotes`, `getOrganization`, `getOrganizations`, `getPerson`, `getPersons`, `getStage`, `getStages` |
| Search | 4 | `searchDeals`, `searchLeads`, `searchOrganization`, `searchPersons` |

Retrieval is the largest group. Twelve of its tools come in singular and plural pairs covering activities, deals, notes, organisations, persons and stages, and `getLeadConversionStatus` stands alone.

In the group that creates and changes records, five tools begin with `add` and cover activities, deals, notes, organisations and persons. The remaining two are `updateActivity` and `convertLeadToDeal`.

The search group covers deals, leads, organisations and persons. Its names are not uniform: `searchOrganization` is singular, whereas the other three are plural.

Leads are handled by one tool from each group: `searchLeads` among the search tools, `convertLeadToDeal` among those that change records, and `getLeadConversionStatus` among the retrieval tools.